**Q: Isn't Claude just a pretrained language model behind an API? I figured pretraining alone is what makes it follow instructions.**

Pretraining alone doesn't do that. A pretrained model, which is initially trained on unlabeled text data, is not inherently good at following instructions or answering questions. RLHF (reinforcement learning from human feedback) was used to create the helpful and safe Claude assistant.

This explanation appeared in the evaluation output of the Claude Cookbook's Retrieval Augmented Generation guide (July 2, 2024, from the Claude 3 era). There, the judge, Claude 3.5 Sonnet, rejected an answer that focused on API integration, versioning and customization and never mentioned RLHF, because it missed the core difference between the base model and the final assistant.